A 700k-word collection of text would fit within 1M tokens on Claude models that precede Claude Opus 4.7, where the rough capacity is 750k words. By the newer estimate it would not fit, because 1M tokens there covers only about 555k words or 2.5M Unicode characters. The gap between the two estimates comes from the current Claude tokenizer, which arrived with Claude Opus 4.7.